**Briefing for Claude Workspace Administrators: Paxton Legal Research**

*Why this may reach you.* Paxton Legal Research is a connector that links Claude to Paxton for U.S. legal research. Claude workspace administrators may need to enable it for the people who want to use it.

*What it can touch.* Paxton describes the connector as read-only. Its searches run against legal sources and do not reach a user's private matter files. Editing documents and uploading documents are both beyond its abilities.

*What users can do with it.* Someone working with Paxton in Claude can open links to sources and pull up the full text of a source. That person can also examine how cases are related through citation and view the status information that is available for them.

*Which tools it adds.* The connector offers five tools, the named operations that Claude can call. The search tools are `search_legal_research`, `search_case_law` and `search_administrative_decisions`. The remaining two are `get_source_text` and `get_citator_info`.

*What to tell people who have no Paxton account.* New users get started at https://app.paxton.ai/sign-up. The order matters: they connect Paxton Legal Research to Claude after their Paxton account has legal research access. For a new user in a workspace, two things may therefore come before the first search, namely legal research access on the Paxton account and an administrator enabling the connector.